**`RejectedExecutionException` in the Anthropic Java SDK**

`RejectedExecutionException` is an error that an asynchronous Claude API call in the Anthropic Java SDK can fail with if the client is closed while the call is still running. To prevent it, wait for async calls to finish before you close the client. Async calls are those made through `client.async()` on an `AnthropicClient` or through an `AnthropicClientAsync`, most of which return a `CompletableFuture`.